**curl example for registering a tunnel CA via the Admin API?**

Maintaining an existing MCP tunnel integration and just need the request laid out.

**Answer:** This is the call to Create Tunnel Certificate:

```bash
curl https://api.anthropic.com/v1/organizations/tunnels/$TUNNEL_ID/certificates \
    -H 'Content-Type: application/json' \
    -H 'anthropic-version: 2026-10-21' \
    -H 'anthropic-beta: mcp-tunnels-2026-05-19' \
    -H "Authorization: Bearer $ANTHROPIC_API_KEY" \
    -d '{"ca_certificate_pem": "<PEM certificate with \n line breaks>"}'
```

Set `TUNNEL_ID` to your tunnel's ID and replace the placeholder with exactly one PEM-encoded X.509 CA certificate, writing its line breaks as `\n` and leaving out any private key. The `anthropic-beta` value is required because the endpoint is in beta. This Claude Admin API endpoint is also deprecated: existing integrations work during the migration window, it will be removed afterward, and `/v1/tunnels` on the Claude API supersedes it.